Suppose a Claude Tag Bundle already holds 230 plugins. Through the Claude Tag API (a beta limited to Claude Enterprise organizations), a developer can resend those 230 IDs unchanged or trim them to 210, and the plugin limit blocks neither update. Introducing one new plugin is different: the request then has to contain no more than 200 distinct plugin IDs in total. When it contains more, the response is a `400` whose error code is `plugin_limit_exceeded`.